An agronomist attached last season's soil spreadsheet to a message in a claude.ai project, then asked the farm-software team to clear it out because the numbers were superseded. The developer removed the project's attachment and assumed only one file had ever existed.

There can be two. In the new projects experience, when a user attaches a file to a message in a project, the project holds its own copy. The Compliance API's Delete file endpoint deletes one of the project's attachments, given the file's current ID, and Delete project deletes the project with its attachments. Either call can leave the file that the user uploaded.

The team's tool should report that the project's copy was deleted and that the agronomist's original upload may still exist. If the spreadsheet must be kept, export it before deleting. Both endpoints require a Claude Enterprise organization and the `delete:compliance_user_data` scope.